During code review at a ski-resort operator, a teammate flags this part of the operations agent's definition as unfinished, because it names no helpers and switches nothing on:

```json
{
  "multiagent": { "type": "multiagent_20261001" }
}
```

For multiagent orchestration in Claude Managed Agents (beta), the block already does a lot. With no other settings, `subagents` (direct delegation) and `workflows` (programs that run many agents in the background) are both enabled. Each also has `inline_agents` enabled, the setting for agents that the agent or a workflow defines itself, so the agent has helpers even though none are listed.

The same type lets one agent use subagents, workflows and an advisor model together, and each of the three can be turned on or off. Amazon Bedrock doesn't accept this type. There the block takes only `coordinator`.